**What strings should an alert match for model, environment, and reply mode changes on a Claude Tag Slack workspace?**

Match these in the `updated_fields` of `ccr_agent_updated`, the Activity Feed event for a setting change on a Slack channel or workspace:

* `model` is reported as `default_model`.
* `environment_id` is reported as `default_environment_id`.
* `reply_mode` is reported as both `self_sleep` and `wake_level`.

The first two simply gain a `default_` prefix. Reply mode takes more care: every change lists both names, so count the pair as one edit or your alert will report two. A match on the literal `reply_mode` never fires. Events are recorded only while the Compliance API is on for your organization. The Claude Tag API is a beta limited to Claude Enterprise organizations.